Mireille maintains a logistics codebase and once asked Claude to check a few hundred files in one long chat. Halfway through, the conversation was crowded with per-file notes, and an interruption meant redoing the turn.

A dynamic workflow in Claude Code fits this job. It is a JavaScript script, written by Claude, that orchestrates many subagents. The workflow runtime executes that script in an isolated environment apart from her conversation, so the per-file findings sit in script variables and never fill Claude's context. The runtime also records each agent's result as the run goes, and that record is why a run can be resumed within the same session.

She describes the audit and asks Claude to use a workflow. Workflows are available on all paid plans, with Anthropic API access, and on Amazon Bedrock, Google Cloud's Agent Platform, and Microsoft Foundry. On Pro, she enables the Dynamic workflows row in `/config`.